**Which Anthropic Education Offering Fits? A Decision Guide**

Three Anthropic offerings relate to teaching and learning: Claude for Teachers, Claude for Education and Claude Academy. The questions below match each one to its audience.

**Are you choosing for a K-12 school or district in the United States?**
Look at Claude for Teachers. Anthropic makes it available to U.S. K-12 schools and districts as an Enterprise offering at no charge. Before planning around that price, note its conditions: the offering is free for qualifying organizations, and the free period lasts through July 30, 2028.

**Are you choosing for a college or university?**
Claude for Education is the relevant product. It is a version of Claude that Anthropic tailored for higher education institutions, so its audience differs from the schools and districts that Claude for Teachers addresses.

**Is the goal to learn how to use AI well?**
Claude Academy addresses that aim. Anthropic describes it as giving users the educational tools they need to learn how to use AI effectively. In the post "Anthropic's approach to teaching and learning AI," the company explains why it is launching Claude Academy and how its own approach to teaching and learning influenced the development.

**Three sample cases**
- An administrator at a U.S. school district would start with Claude for Teachers and would need the district to be a qualifying organization for the free terms to apply.
- A university official would start with Claude for Education.
- A user who wants to become more effective with AI would start with Claude Academy.